Embedded resources were the MCP-UI project's way of delivering interfaces when SEP-1865 was written: the server returns the UI resource inside the tool result. SEP-1865, created on 2025-11-21 to define the MCP Apps extension to the Model Context Protocol (MCP), weighed this option and acknowledged that it is more convenient for server development. The proposal deferred it anyway, citing gaps in performance optimization and challenges in the UI review process. MCP Apps went with predeclared `ui://` resources that tools reference via metadata. As a Final proposal, SEP-1865 is a historical record of that decision.